**Decision Guide: Does the PayPal Connector for Claude Cover Your Task?**

The PayPal connector in the Claude marketplace is the PayPal MCP server, which enables AI agents to interact with PayPal. The questions below compare a task with what the connector's listing states.

**Does the task fall within the stated scope?** According to the listing, the server allows AI assistants to access and manage, programmatically, PayPal account information, transaction details and payment processing. The listing also mentions other financial services offered by PayPal, but only as "potentially" within reach.

**Does it belong to an area that has tools?** The listed tools span eight areas: products, disputes, invoices, orders, refunds, transactions, shipment tracking and subscriptions.

**Is the task about an order or its payment?** The order tools are `create_order`, `get_order` and `pay_order`.

**Is money going back to a buyer?** Refunds have two entries in the listing, `create_refund` and `get_refund`.

**Do you need to see transactions?** One tool is listed for them, `list_transaction`.

**Is the question about tracking a delivery?** Shipment tracking is represented by `create_shipment_tracking` and `get_shipment_tracking`.

**Is there a dispute?** The listing names `list_disputes` and `get_dispute`, along with `accept_dispute_claim`. Of the three, `accept_dispute_claim` is the only one whose name refers to an action other than listing or getting.

When a task matches one of these areas, the listing's "Add to Claude" link is where the connector is offered.